A built-in or MCP tool that requires confirmation needs an answer from your client, so an event loop for Claude Managed Agents (beta) has to include code for those requests. Resist the shortcut of saying yes to all of them, since that turns the `always_ask` permission policy into `always_allow` in practice. The events to answer are the ones of type `agent.tool_use` or `agent.mcp_tool_use` whose `evaluated_permission` is `ask`.